**Delegation, different tools, or isolation in Claude Code**

A piece of work in Claude Code may call for tool access that differs from the main conversation's. It may also need to stay isolated from the main context, or simply be handed off to its own execution context. Any of these needs points away from a skill, whose instructions join the existing conversation, and toward a subagent, which works independently in a separate context.